# Walkthrough: pinning a CMEK key to two named workspaces

An organization on Claude Platform on AWS has two workspaces attached to one customer-managed encryption key (CMEK) in AWS KMS. The team wants those two, and no others in the account, to reach the key, including for `kms:DescribeKey`.

**Ruling out the looser options.** Deleting the `StringEquals` entry while keeping the wildcard `ArnLike` entry opens the key to every workspace in the account. Listing compartment IDs in `StringEquals`, as Anthropic's sample policy does, limits only encryption and decryption. Neither meets the goal.

**Building the ARNs.** Each workspace ARN follows this pattern, and its last segment is the workspace ID (prefix `wrkspc_`), not the compartment ID:

```text
arn:aws:aws-external-anthropic:<REGION>:<AWS_ACCOUNT_ID>:workspace/<WORKSPACE_ID>
```

**Editing the policy.** In both statements for `aws-external-anthropic.amazonaws.com`, the crypto one and the describe one, the team swaps the wildcard value for an array:

```json
"ArnLike": {
  "aws:SourceArn": [
    "arn:aws:aws-external-anthropic:<REGION>:<AWS_ACCOUNT_ID>:workspace/<FIRST_WORKSPACE_ID>",
    "arn:aws:aws-external-anthropic:<REGION>:<AWS_ACCOUNT_ID>:workspace/<SECOND_WORKSPACE_ID>"
  ]
}
```

With the arrays in place, `StringEquals` may stay or go. If it stays, its list must name the compartment IDs of both workspaces, since every list has to include each workspace the key is already attached to.

**What the team leaves alone.** The `aws:SourceArn` condition changes value but never disappears from either statement, because every organization on the platform shares this service principal and the condition confines it to workspaces in this account. The team adds no `aws:SourceAccount` condition, as Anthropic's calls send only the source ARN, and no IP-based restriction.